Seven days is the default idle limit for a session's `/workspace` volume when self-hosted Claude Managed Agents runs on Docker Compose. Beyond that limit, a check can delete the volume along with the session's files. An operator who needs a different limit changes it in `.env`, where the variable is named `CMA_SANDBOX_WORKSPACE_KEEP`.